**How to Mark Up a SaaS Agreement the saas-msa-review Way**

These steps follow the instructions that the saas-msa-review skill gives Claude. The skill belongs to the Commercial Counsel plugin in Anthropic's claude-for-legal repository.

**1. Know the position that the edit must reach.** The default is the smallest edit that achieves the team's playbook position. For liability, the practice profile (the plugin's record of the team's playbook) should hold four positions: the direct cap as a multiple of fees, indirect damages as excluded, capped or uncapped, the carveouts acceptable above the cap, and the acceptable cap base definition. A playbook with one "standard position" field prompts a suggestion to split it into direct/indirect/carveouts/base.

**2. Read the exact words.** Quote the cap base verbatim. A "12-month cap" might refer to total fees ever paid, fees under the current order form, fees over the last 12 months of usage, fees payable in the current 12-month period, or fees paid in the 12 months before the claim. The amounts can be an order of magnitude apart, so flag ambiguous language for confirmation before signing.

**3. Start with the smallest edit.** Change a word before a phrase ("twelve (12)" to "twenty-four (24)"), and a phrase before a sentence ("paid by the Buyer" to "paid and payable by the Buyer"). Restructure a subclause before replacing the sentence, and replace a sentence before the clause.

**4. Replace a whole clause only as a last resort.** Do it when the counterparty's version is so far off that surgical edits would be harder to read than a fresh draft, and say so in the transmittal.

The skill's reasoning is that a redline, or marked-up draft, is "a negotiation artifact, not a rewrite." Wholesale replacement is aggressive, forces a full re-read and discards sound drafting, while small edits signal specific asks and are faster to read, understand and accept.